**Some plugins from a downloaded repository never arrive**

Aisha, an organization owner at a housing authority, uploads the ZIP of a repository that lists eight add-ons. Two of them are never added, and she finds that their entries point to files kept somewhere else.

This is how marketplace archives work in Claude for Government. A marketplace archive is a zip holding several plugins, uploaded with **Add plugins** on the **Plugins** card under **Settings > Config**. The administrator selects which plugins to add from it. Each plugin sits in its own subdirectory, and the marketplace listing points at those subdirectories. Only plugins whose files are packaged inside the archive are added, so a listing entry that points to a plugin hosted elsewhere is skipped. For Aisha's two missing plugins to come from the archive, their files must be inside it, each in a subdirectory that the listing points at.